**Q: What is Vambe, and what does it actually sell?**

Vambe is a small software startup from Chile that builds conversational AI for mid-sized businesses across Latin America. Its platform works inside two messaging apps, WhatsApp and Instagram, where it automates sales conversations, qualifies leads (sorts out which prospects are likely to buy), schedules appointments and completes transactions. The platform also connects to systems a business already runs: its CRM (customer relationship management software), its booking tools and its payment processors. Vambe is the subject of a Claude Platform customer case study, which describes Claude as powering Vambe's conversational AI platform across multiple industries.